# Questions scientists ask before starting AI Fluency for Scientists (beta)

**Is this Claude Academy course meant for me?**
It is if you are a working life scientist. Bench, computational and clinical researchers are all in the intended audience.

**Do I need to have used AI before?**
No AI experience is needed. Most lessons are hands-on exercises in Claude, and each one runs from 2 to 7 minutes.

**What will I be able to do afterward?**
The course names three abilities. You will be able to get help analyzing sensitive data without sharing that data. You will be able to ask for answers that you can check, because the code, assumptions and sources are shown. You will also be able to hand off a whole workflow and test whether the result can be trusted.

**Do I leave with anything I can keep using?**
You build three things: a workspace where Claude already knows your research, so you stop explaining it; an agent that finds the new papers in your field and reports to you every week; and a five-task benchmark that shows whether a new model is better at your work.

**What should happen before I give an AI my work?**
The course advises making a plan for how you will collaborate with the AI and setting rules for what data you feel comfortable sharing with it.

**Why are the answers I get so generic?**
AIs tend to give generic answers unless they have context about your work. The course shows what an AI needs to know to be helpful and how to make that context persist between sessions.